Two tools, `search_docs` and `execute`, appear under the Tools heading of a Claude marketplace plugin that gives users access to their visibility, citation and AI bot traffic data directly from Claude. The plugin that lists this pair is Profound, and the data it pulls is the user's Profound data.